Paying roughly double while the work per task rises only slightly describes one model choice on the Claude Platform. The return was a solve rate about 5 percentage points higher across 478 SWE-bench Pro coding problems in Anthropic's runs. The baseline was Claude Sonnet 5.5 at `high`, its default effort level (effort exchanges cost for intelligence). The pricier, higher-scoring option was Claude Opus 5.5 at `medium`, which is that model's default.